A product manager's Python tool asks Claude to review twenty feature specs by handing them off to helper agents. He assumed each spec would be delegated, the reviews merged, and the conclusions double-checked, and a colleague tells him none of that is promised.

The colleague is right. His tool uses subagents in the Claude Agent SDK, where Claude is the orchestrator and decides turn by turn what to delegate. Nothing guarantees that it delegates every piece, combines the results at the end, or verifies anything.

When those steps must happen, a dynamic workflow fits better. Claude writes a JavaScript script, the Claude Code runtime executes it, and verification runs because the script says so. He allows the `Workflow` tool in `allowed_tools`, asks "use a workflow to…" in the prompt, and uses `claude-agent-sdk` 0.2.90 or later. The price is more tokens.